**Q: One bad actor, thousands of good customers. How do Claude API user profiles help?**

They can narrow who is affected by enforcement. A user profile represents one end customer, that is, a customer who uses Claude through your product or platform. When you send the profile's ID with each request you make for that customer, Anthropic can distinguish their API traffic from your other end customers' traffic and from your own usage. A restriction or a ban can then apply to that single user profile rather than to your entire organization. Without user profiles, all of the requests simply arrive under your organization, and one end customer's usage can lead to a restriction or ban on the whole of it.